**Worked example: from lockfile to first Daytona session**

A developer wants to try the Daytona demo in anthropics/claude-quickstarts, which gives each managed-agent session its own Daytona sandbox. She has Python 3.11+, `jq`, a Daytona API key and `ant` CLI 2.0 or later. She has run `ant auth login` once; exporting `ANTHROPIC_API_KEY` would also have worked.

In `managed-agents/self-hosted-sandboxes/webhook-demo/` she runs `ant apply .`. The command reads an agent from `agents/webhook-demo.md` and a self-hosted environment from `environments/webhook-demo.yaml`, displays the plan, and creates both when she approves. Their IDs go into `claude-lock.json`. Had she already run this step for another of the five webhook-started providers, she would skip it, because they all use the same directory.

The lockfile is keyed by the file that declares each resource. The environment's path therefore yields its `env_...` ID, and she mints a key for that environment in the Console under Environments, the environment, then Keys.

Once the webhook app is running under uvicorn and registered, she tests from the `daytona` directory:

```sh
lock=../webhook-demo/claude-lock.json
agent=$(jq -r '.resources["./agents/webhook-demo.md"].id' "$lock")
environment=$(jq -r '.resources["./environments/webhook-demo.yaml"].id' "$lock")
ant beta:sessions create --agent "$agent" --environment-id "$environment" \
  --initial-event '{type: user.message, content: [{type: text, text: "Which tools do you have? Try each one."}]}'
```

The initial `user.message` event asks the agent to try its tools. In uvicorn's output she looks for a line of the form `[webhook] work=... session=... sandbox=... (created)`.